The PDF document type for Claude API citations is meant for PDF files that contain text content. On receiving one, the API extracts the text and chunks it into sentences, the same chunking unit that plain text documents use. The citation format differs, however: a PDF citation locates its passage by page number, and page numbers are 1-indexed, so the first page is page 1.